**One application for thirty collaborators**

Professor Grace Whitfield coordinates a medical research consortium whose members join and leave every term. She was about to ask each of her thirty collaborators to open an account and request free Claude API credits individually.

For research programs with multiple researchers and collaborators, Anthropic recommends a different setup for its AI for Science Program: create a single account that represents the entire research program and submit an application through the application form. If it is approved, Anthropic allocates the credits to a single organization ID.

From there Grace can distribute credits flexibly among her researchers, add or remove collaborators as needed, monitor usage across the team, and ensure compliance with Anthropic's policies. Should the consortium's needs change significantly over time, she submits an updated application to discuss potential adjustments to the allocation.